**Besides choosing the agent, what can I hand to a Claude Managed Agents session when I start it from TypeScript?**

Two optional attachments cover files and credentials on `client.beta.sessions.create`. `resources` mounts files that you uploaded earlier, and `vault_ids` attaches vaults, which hold the credentials for the agent's MCP servers. Each call below also passes `agent`, `environment_id` and `async_tools`.

```typescript
// Mounting an uploaded file
const fileSession = await client.beta.sessions.create({
  agent: { type: "agent", id: agent.id, version: agent.version },
  environment_id: environment.id,
  async_tools: { type: "enabled" },
  resources: [{ type: "file", file_id: file.id, mount_path: "/data.csv" }],
});

// Attaching MCP credentials
const mcpSession = await client.beta.sessions.create({
  agent: agent.id,
  environment_id: environment.id,
  async_tools: { type: "enabled" },
  vault_ids: [vault.id],
});
```

The agent has to exist before either call. Create it once, store its ID and reuse that ID for later sessions.